Zero data retention (ZDR) and HIPAA readiness each come with eligibility that Claude Platform documents feature by feature. A statement about one feature's eligibility is a statement about that feature only. Each feature has to be checked individually in the API and data retention documentation.